Unassigned phone numbers in Zoom Phone can be deleted or, for a given site, updated, and each action has its own endpoint. Deleting them is `DELETE /phone/numbers`, a path with no ID in it. Updating a site's unassigned numbers is `PATCH /phone/numbers/sites/{siteId}`. The Zoom Phone API inventory in the Zoom plugin of Anthropic's knowledge-work-plugins GitHub repository names the deletion `deleteUnassignedPhoneNumbers` and the site update `updateSiteForUnassignedPhoneNumbers`.